A value of 0 marks the first position in an organization's transparency log (beta), because positions in this append-only, signed record are zero-based. An `anthropic_access` activity, which Access Transparency writes to the Compliance API Activity Feed when Anthropic personnel view covered content, reports its position as an integer. Code reading the feed should allow for the integer to be missing, since it is present only when the event has a leaf in the log. Its field name is `transparency_log_leaf_index`.